One Console Admin API key (`sk-ant-admin01-...`) serves two APIs. It reads the Activity Feed of Claude's Compliance API, provided it was created while the Compliance API was on, and it manages the Claude Console organization through the Admin API. Handle it as you would a production database credential: keep it in a secrets manager, and never put it in source control or in SIEM forwarder configuration.